After the Claude API's server-side fallback (beta) moves a refused request to another model, the fallback attempt's `usage.iterations` entry may list tokens as cache reads that would otherwise be cache writes. The API makes that adjustment automatically. The amount is sometimes zero, and none is given on turns where sticky routing skipped the first model and served the turn. This adjustment is called fallback credit.